At a publishing house, three managers each own a piece of the AI rollout. HR runs an attitude campaign, the learning team books workshops, and IT decides who gets which tools. They rarely meet, and Amara, the chief of staff, wonders whether these can stay separate projects.

Claude Academy's "Building AI-fluent organizations" speaks to leaders in her position. It identifies three levers of organizational transformation with AI: the mindsets people hold, the AI-related skills they can use on complex tasks, and the access they have. For leaders building a culture of AI fluency, these levers work as one system. Amara's three workstreams map onto the three levers, so the guidance points her toward planning mindsets, skills and access together under one view and not as three unrelated efforts.